Tomasz has a finished plan for selling his warehouse software to new markets, but nobody has time for the weekly chores it creates, such as sending outreach, tidying customer records and scheduling briefings. Anthropic's Founder's Playbook for AI-native startups positions Claude Cowork as the tactical execution layer of a Scale-stage go-to-market (GTM) function. The work it lists for Claude Cowork includes content pipelines, outbound sequences, analyst briefing logistics, newsroom and PR cadences, CRM hygiene, and pipeline reporting, along with many other recurring cycles. The playbook says these cycles are what turn GTM strategy into actual commercial motion. In its division of labor, Claude helps build the foundational resources such as messaging and sales playbooks, and Tomasz hands the repeating tasks that follow from them to Claude Cowork.